**Q: My code sends beta headers on every call to Anthropic's /v1/files and /v1/skills endpoints. Now that those APIs have left beta, will my requests start failing unless I strip the headers out?**

They won't. According to Anthropic's changelog, requests to `/v1/files` (the Files API) and `/v1/skills` (the Skills API) no longer need beta headers, though requests that still send them keep working. An existing integration that includes the headers therefore continues to function, and new code can leave them off. The headers stopped being required when Anthropic moved the Files API and the Skills API out of beta and made them stable APIs, in the same announcement that took Enterprise user management out of beta.